**Onboarding letter: how our recipe app gives cookbooks to Claude**

Welcome to the team. Your first ticket touches our code for the Claude Files API, the service that stores a file so that Messages API requests can point to it by ID. Here is how that code works in the Python SDK.

Check your environment first. The Files API is out of beta, so we call `client.files` and send no `files-api-2025-04-14` header. That style requires SDK 0.124.0 or later.

Everything happens in two steps. `client.files.upload(file=...)` stores the cookbook and returns an object with an `id`. `client.messages.create(...)` then takes that ID as `file_id`, in a content block whose source type is `"file"`. One upload serves as many calls as we like.

```python
import anthropic

client = anthropic.Anthropic()

uploaded = client.files.upload(
    file=("cookbook.pdf", open("cookbook.pdf", "rb"), "application/pdf"),
)
print(uploaded.id, uploaded.size_bytes)

response = client.messages.create(
    model="claude-opus-5-6",
    max_tokens=16000,
    messages=[{
        "role": "user",
        "content": [
            {"type": "text", "text": "Which recipes use lentils?"},
            {
                "type": "document",
                "source": {"type": "file", "file_id": uploaded.id},
                "title": "Winter Cookbook",
            },
        ],
    }],
)
for block in response.content:
    if block.type == "text":
        print(block.text)
```

We pass `file` as a `(filename, content, content_type)` tuple. You may also see a `pathlib.Path` (any `PathLike` works) or an open binary file object; all three forms are accepted. `uploaded.size_bytes` reports the size in bytes.

PDFs and text documents travel in the user message as `document` blocks. Both `title` and `citations` are optional there, and this request sets only the first.

Last, `response.content` is a list of content blocks, not a string. The loop picks out the blocks of type `"text"` and prints them.